**How do I make a Claude Code hook stop a tool call without building JSON?**

*I'd like to keep my `PreToolUse` script simple. Can it just refuse the call and say why, or do I have to produce structured output?*

Write the reason to stderr and exit 2. Exit code 2 is a blocking error, and on events that can block, Claude Code stops the action. On an event such as `PreToolUse`, the block holds when stdout is empty, when it is plain text, when it is JSON that can't be parsed, and when it is JSON that fails schema validation. In all four cases your stderr becomes the reason for the block.

```bash
echo "Blocked: rm commands are not allowed" >&2
exit 2
```